To give calendar entries to an agent in the freeform breakout of Anthropic's Agent SDK workshop, a participant writes each entry as an object with a date, a time, a title, a list of attendees and notes, then collects the objects in one array:

```json
[{"date": "YYYY-MM-DD", "time": "HH:MM", "title": "...", "attendees": ["..."], "notes": "..."}]
```

The array is saved in `02-breakouts/freeform/data` as `calendar.json`, which is the file that the `schedule` tool category expects.